**Which Office agent span do I count if I want the number of user turns?**

Count `agent.query` spans. In the telemetry that Office agents send to a custom OpenTelemetry collector, `agent.query` is the root of the span tree, and exactly one is emitted for each user turn. Its SpanKind is INTERNAL. It holds the turn-level context: session identity such as `session.id`, document context such as `document.url`, and MCP server status in the `mcp.*` attributes, which are populated only when the user signs in with a Claude account. Don't count `agent.stream` for this purpose, because that child span is emitted per API call to Claude, not per turn.